**Q: My validator for Claude's text editor tool demands that every line number be 1 or greater. Are there legitimate values it would throw out?**

Yes, there are two. In the `view` command, `view_range` holds a start line and an end line, counted from 1, and an end line of -1 means "continue to the end of the file". In the `insert` command, `insert_line` is the line after which the new text goes, and 0 puts that text at the beginning of the file.

```json
{"command": "view", "path": "primes.py", "view_range": [24, -1]}
```

```json
{"command": "insert", "path": "primes.py", "insert_line": 0, "insert_text": "# Prime utilities\n"}
```

The first `input` reads from line 24 onward, and the second adds a comment above everything else. Allow -1 as the end of `view_range` and 0 as `insert_line`.